**Disk cleanup removed the tool while it was still serving**

To free space, Kwame, a graduate student, wiped some directories on his lab workstation, and the Claude Code installation went with them. New sessions from his phone now fail with `Session failed: program not found:`.

His terminal was running `claude remote-control`, the Remote Control server that connects local Claude Code sessions to claude.ai/code and the Claude mobile app. When the program file the server started from is gone and Claude Code finds no newer version to run, new sessions fail. The error may also read `Session failed: spawn error:` with `ENOENT`. To recover:

1. Stop the server.
2. Install Claude Code again if `claude` doesn't run in the shell.
3. Run `claude remote-control` again.

Before v2.1.318, new sessions failed this way even when a newer version was installed.